**Troubleshooting: Streamed Tool Use in the Claude API Looks Empty, Stalled or Cut Off**

The behavior below is what the Claude Cookbook's Retrieval Augmented Generation guide, published July 2, 2024, recorded about the Claude API in the Claude 3 era. A streamed response arrives as a series of events, and a delta is an event that carries a piece of a content block.

*Symptom: the first event has no content.*
Nothing is broken. The `message_start` event comes first and holds a Message object whose content is empty. The content follows in content blocks, each with start, delta and stop events. After those come `message_delta` events and a final `message_stop`, and ping events may be dispersed throughout.

*Symptom: a delta for a tool call is not complete JSON.*
Deltas for `tool_use` blocks contain partial JSON strings for the `input` field. They differ from text deltas, which are simple text updates. The partial strings can be accumulated to build the tool input.

*Symptom: events pause while a tool call is streaming.*
Delays between events can occur for `tool_use` deltas. The reason is that the model emits one complete key-value pair at a time, so a gap alone does not show that the stream has failed.

*Symptom: the response ends with an incomplete tool use block.*
Check whether the response reached the `max_tokens` limit. If that limit cut the block short, send the request again with a higher `max_tokens` value. This case differs from the pause above: a pause is ordinary streaming behavior, while truncation at the limit calls for a retry.